A sheet-music transcription service has an agent that passes scans to one notation-checking helper and asks a second model about tricky passages. Its developer wants the exact request body for moving it to the newer multi-agent setup.

In Claude Managed Agents (beta), this move from `coordinator` to `multiagent_20261001` is a single agent update carrying a complete `multiagent` block:

```json
{
  "multiagent": {
    "type": "multiagent_20261001",
    "subagents": {
      "type": "enabled",
      "predefined_agents": [
        { "type": "agent", "id": "agent_01HqR2k7vXbZ9mNpL3wYcT" }
      ]
    },
    "advisor": { "type": "enabled", "model": "claude-opus-5-6" }
  }
}
```

The helper's entry keeps the form it has today and goes in `subagents.predefined_agents`. The `advisor` setting names the model that the agent consults, and it is included because this agent has one. Everything must travel together, since the update replaces the old block. With `workflows` and `subagents.inline_agents` omitted, both become enabled by default. The new type isn't available on Amazon Bedrock.